Upgrades and syncs of a Helm-deployed MCP tunnel stack in Claude Enterprise keep working after the Secret that held the setup token is gone. For that reason, cleaning up after setup means deleting the Secret while leaving the install's related chart value untouched. The value to keep as it is, for that install, is `certificates.setupTokenSecret`.